**`types.TextResourceContents` and MIME-based parsing in Python**

`types.TextResourceContents` is the type that a Python Model Context Protocol (MCP) client checks for before parsing a text resource read from an MCP server. Inside that check, the MIME type picks the path. A resource marked `application/json` goes through `json.loads` and becomes a Python object, while any other text resource is returned as a string from `resource.text`.

```python
if isinstance(resource, types.TextResourceContents):
    if resource.mimeType == "application/json":
        return json.loads(resource.text)

    return resource.text
```